An admin screen for a tabletop campaign generator lets staff type in which models should take over when a scene is declined. One person enters the word `auto`; another pastes five model names. Both settings break the app.

The values end up in `fallbacks`, the request field of server-side fallback, a Claude API beta (header `server-side-fallback-2026-07-01`) that retries refused requests on another model. The field accepts two forms. One is a specific string:

```json
"fallbacks": "default"
```

The other is a list holding three entries or fewer. A different string, like `auto`, returns the 400 error `fallbacks: Input should be a valid array`. A list that runs long returns `fallbacks: List should have at most 3 items after validation, not {count}`, where `{count}` would be 5 here.

The developer replaces the text box with a choice between `"default"` and up to three model pickers.